**Q: Multiple choice isn't enough for me. I need my agent's user to go through a proper several-step setup form. What should I reach for in the Claude Agent SDK?**

Build a custom tool. Custom tools are the Claude Agent SDK's choice for collecting structured input such as forms, wizards or multi-step workflows, which go beyond the multiple-choice format of `AskUserQuestion`. That tool, which Claude calls to ask clarifying questions, supports 1-4 questions per call with 2-4 options each, and Claude writes those questions and options. It handles a quick choice like which database to use. A setup wizard with several steps is the kind of input that calls for a custom tool.